**`allowed_fallback_models`**

`allowed_fallback_models` is a field on a model that lists the fallback models it permits for server-side fallback, the Claude API beta that retries a refused request on another model. To see it, retrieve the model while sending the `server-side-fallback` beta (`server-side-fallback-2026-07-01`):

```text
GET /v1/models/{model}
```

A `fallbacks` entry that names a model outside this list causes a 400 `invalid_request_error`.